Before implementing a call to the Zoom AI Companion API, such as `GET /aic/users/{userId}/conversation_archive`, a developer should look up the exact scopes (permission names) on that operation's Zoom API Hub page. The reason is that each operation defines its own scope names, and these are frequently granular. This advice comes from `ai-companion.md`, the AI Companion reference in the rest-api skill of the Zoom plugin in Anthropic's knowledge-work-plugins repository.